# Updating telemetry destinations in the Claude API

An organization that exports OpenTelemetry spans from the Claude API describes each target as a telemetry destination. A destination belongs to the organization and combines four things: an OTLP/HTTP endpoint, the request headers sent with every delivery to that endpoint, settings for what the exported spans contain, and the set of workspaces it covers. A workspace's spans go to every enabled destination that covers that workspace, so two enabled destinations with overlapping scope both receive them.

An existing destination is changed with one endpoint:

```
POST /v1/organizations/telemetry_destinations/{destination_id}
```

The path parameter `destination_id` is the destination's ID, which has the form `tdst_...`. A call can alter the destination's settings, its state, or the workspaces it covers.

Updates are partial. The body has six possible fields: `display_name`, `endpoint_url`, `headers`, `state`, `traces` and `workspaces`. At least one must be present, and any field left out keeps its stored value. The registered headers are the single exception, because a change to the endpoint's hostname or port removes them.

A successful call returns the `TelemetryDestination` object. The example 200 response has these fields:

| Field | Contents |
|---|---|
| `id`, `type` | The ID, and the type `"telemetry_destination"` |
| `created_at`, `updated_at` | Timestamps |
| `display_name`, `endpoint_url` | The name and the base URL |
| `header_names` | A list of strings |
| `state` | For example `{"type": "enabled"}` |
| `workspaces` | For example `{"type": "all"}` |
| `traces` | `content_mode`, `enabled`, `endpoint_url`, `max_content_bytes` |
| `delivery_health.traces` | `last_error`, `last_error_at`, `last_success_at` |